**I replay stored history on every Claude API call. An old system-role instruction now sits several turns back. Does it have to be moved to the end?**

It can stay where it is, provided the entry right after it is an `assistant` turn. A mid-conversation system message, meaning a `{"role": "system", ...}` item in `messages`, has two permitted positions: at the very end of the list, or immediately before an `assistant` turn. So user, system, assistant, user is a valid order, while a user message directly after the system entry is not.

The entry before it matters as well: that must be a user message or an `assistant` message ending in server-tool use, which rules out `messages[0]`. All of this holds only on models that support the feature; others return a 400.